**`code_challenge_methods_supported` for a Claude MCP connector**

`code_challenge_methods_supported` is a field in the OAuth authorization server metadata that lists the code challenge methods the server supports. For a Model Context Protocol (MCP) server used as a Claude connector, the metadata should advertise this value:

```text
"code_challenge_methods_supported": ["S256"]
```

The metadata is the JSON document served at `/.well-known/oauth-authorization-server` or `/.well-known/openid-configuration`. Check the field while running the discovery metadata step of the connector diagnostic checklist.